After rebuilding his clinic app with AI from a design spec, Luis clicked through every screen, saw no errors and was ready to call it done. He is a computer science student taking Claude Academy's "AI Fluency for Builders" course.

The Clinic Wait Time Project, Part 3, the exercise in the lesson "Discernment for user experience", continues past the rebuild. Luis next critiques the result with two questions: where did AI nail it, and where is the app technically correct but experientially flat? A screen that works without errors can still fall into the second group. He then runs a quick accessibility audit and documents what AI missed. The lesson's accessibility checks are color contrast, screen reader and keyboard navigation.